Plaud is a plugin listed in the Claude marketplace, at claude.com/marketplace/plugins/plaud. Its listing sums up the purpose in one line: "Search and extract insights from your Plaud recordings." The plugin works as a connection between Claude and the voice recordings that a user keeps with Plaud AI, so that those recordings can be searched from within Claude.